Git, `curl`, `jq`, and ripgrep are the packages required in any sandbox image that you build yourself for workers on a self-hosted Claude Managed Agents server. Git must be version 2.38 or later. Ripgrep is what the worker's `grep` tool uses for its searches. Kubernetes deployments add a fifth requirement, `nc`, and it must support the `-z` and `-w` options as well as IPv6. The sandbox's startup checks rely on it.